A senior staff scientist has seen too many analyses that only their author could repeat. As his lab trials an AI research tool, he wants a direct check that results survive a handoff.

Anthropic's adoption roadmap describes a reproducibility test that it calls specific to Claude Science. The procedure has three steps. Take an artifact produced in week one of the pilot. In week four, hand its provenance bundle, the record of how that artifact was produced, to a different scientist. Then confirm that this scientist can re-run it cold.

The roadmap counts this as the third pilot metric and calls it cold-reproduce rate. It sits beside cycle time, which compares analysis duration before and after Claude Science on the same dataset class, and keep-rate, which is how often a result is trusted without being re-run by hand.